**Which operations does `/v1/tunnels` cover?**

*Scoping an internal admin tool for MCP tunnels. I need to know what the REST API can do before I promise features.*

The Tunnels REST API on Claude Platform, located at `/v1/tunnels`, supports three groups of operations:

- **Tunnel lifecycle:** create tunnels, list them, and archive them.
- **Certificates:** register CA certificates on a tunnel.
- **Tunnel token:** reveal it or rotate it.

Before you commit to a delivery date, check that you have access. MCP tunnels on Claude Platform are in research preview, and you have to request access at https://claude.com/form/mcp-tunnels to try them. Your tool will authenticate with a Workload Identity Federation access token scoped `workspace:manage_tunnels`, since Admin API keys aren't accepted.